**Q: We keep arguing over whether a percentage-off code or a free shipping threshold actually makes us more money. Can the Shopify Sales & CRO Skills - Automations.app plugin for Claude run those numbers?**

That comparison is what its `shopify-discount-profit-calculator` skill is for. For Shopify offers it calculates break-even conversion, the conversion level at which an offer pays for itself, along with contribution profit. The offer types it handles are percentage coupons, free shipping thresholds, bundles, and no offer at all, so running no promotion can be one of the options under comparison. The skill compares expected orders and also checks discount stacking, the case where more than one discount applies together.